When one Slack channel's Claude Tag requests arrive at a service with no credential while other channels' requests carry it, look at how that channel's access is set. Normally a request let through by an allow entry (a Bundle rule permitting a host) still picks up a matching Bundle credential, even from a wider level. Some channels are barred from workspace-level and wider credentials, though, and their requests can go out bare. That restriction, which applies in Anthropic-hosted environments, is channel-only access. Claude Enterprise organizations manage allow entries with the beta Claude Tag API.